**Q: Our `inferenceModels` list has `claude-opus-5`. That covers `claude-opus-5-5` as well, doesn't it? Third-party (3P) Claude Desktop deployment.**

It used to, but Claude Desktop v5.1231.0 (2026-11-10) ended that. For third-party deployments, the release changed each model ID in `inferenceModels` to allow only the version it names, so `claude-opus-5` no longer also allows `claude-opus-5-5`. To allow both versions, list both IDs.

The same release carried a second change worth checking while you edit the list. On the Claude API, a list made up only of retired Opus 4 or 4.1 models no longer starts sessions, so you need to list a current model.